`AnthropicGoogleCloud`, from the Anthropic Python SDK, sends a message to Claude through Google Cloud using Application Default Credentials when no credential argument is passed. Run `gcloud auth application-default login` beforehand. Then construct the client with a project, location and workspace ID, call `messages.create`, and print the blocks of type `text`:

```python
from anthropic import AnthropicGoogleCloud

client = AnthropicGoogleCloud(
    project="your-gcp-project",
    location="us-central1",
    workspace_id="wrkspc_...",
)

message = client.messages.create(
    model="claude-haiku-5-5",
    max_tokens=1024,
    messages=[{"role": "user", "content": "Hello!"}],
)
for block in message.content:
    if block.type == "text":
        print(block.text)
```